Developers who write Go in Claude Code and want code intelligence and refactoring backed by the language's official server can get it from a marketplace plugin. The server in question is gopls, and the plugin that integrates it into Claude Code appears in the Claude plugin marketplace under the name Go LSP (gopls).